Claude in Chrome, Anthropic's browser extension for Chrome, can organize a Google Drive. It scans the files in the Drive, creates a folder structure, and moves files into the folders where they belong. Along the way it flags duplicates and old files for the user to review. The user's job becomes approving the changes, while Claude does the sorting. The extension is available to all paid Claude subscribers.